**Can someone with an old database backup and our previous encryption key still do damage? We already rotated that key on self-hosted Claude Managed Agents because it may have leaked.**

Yes. Holding the earlier key and an old backup, they can still sign workers' tokens, so the signing key needs replacing too. Do it during the upgrade, immediately after you back up the database. Confirm that every server has stopped, then run this in your database:

```sql
DELETE FROM store_config WHERE key = 'worker_token_key';
```

The new release creates another key at startup. If your upgrade is already done, stop running work first, stop every server, run the statement, and start the new release again.